In Claude Managed Agents (beta), the `rubric` of a `user.define_outcome` event lists the criteria that a separate grader checks the agent's artifact against. Each criterion should be explicit and gradeable, such as "CSV has a numeric `price` column". A line like "data looks good" is too vague. The grader scores every criterion independently, so imprecise wording produces noisy iterate, grade and revise loops.